**Q: I read that MCP servers aren't supposed to start sampling or elicitation on their own anymore. Was a ban the only option anyone looked at?**

No. SEP-2260, a Model Context Protocol proposal created 2026-02-16 (Standards Track, Final status), requires that server-to-client `roots/list`, `sampling/createMessage` and `elicitation/create` requests be associated with an originating client request, such as a `tools/call` being processed. It weighed three alternatives and rejected each: soft deprecation with **SHOULD NOT** language, keeping the ambiguous **SHOULD** wording already in the transport specification, and creating a capability flag such as `sampling.standalone`. Server-to-client `ping` is excepted from the restriction. The proposal is a historical record of the accepted design, so the current MCP specification and its changelog hold the authoritative requirements.